Noura administers the developer platform at a media company. Her team's rules about what may ship are checked whenever reviewers remember them, so one squad follows them closely and another barely does. She keeps a checklist pinned in chat as a stopgap.

Claude Academy's AI-native SDLC playbook recognizes the pattern: in the traditional software development lifecycle (SDLC), governance occurs in review cycles, often inconsistently. In the AI-native Deploy stage, governance is enforced as the AI acts, and hooks serve as the approval gates. The difference is when the rule applies. Enforcement happens during the AI's work instead of waiting for a later review round. Noura's entry point is the Deploy play called "Hooks as approval gates." It is one of six plays with no prerequisites, so she can adopt it before changing any other stage.